**Packages for the LlamaIndex ReAct agent tutorial**

`llama-index`, `llama-index-llms-anthropic` and `llama-index-embeddings-huggingface` are the three Python packages installed by the Claude Cookbook's LlamaIndex ReAct agent tutorial (March 2024). The first is LlamaIndex itself. The second lets LlamaIndex use Claude as its LLM. The third supplies the Hugging Face embedding model that the tutorial configures alongside Claude. The notebook installs them with these commands:

```python
%pip install llama-index
%pip install llama-index-llms-anthropic
%pip install llama-index-embeddings-huggingface
```